At a podcast network, the usual habit is to paste commands one by one, glance at the output and restart. The operator of Claude's link to the ad-booking tools would like a failed certificate check to block the restart automatically.

The Helm procedure for moving a Claude Enterprise MCP tunnel to a certificate authority (CA) that setup added already works that way. With OpenSSL 3, export the stored CA (this overwrites any local `ca.crt`), then run the chain:

```bash
kubectl -n mcp-tunnel get secret mcp-tunnel -o jsonpath='{.data.ca\.crt}' | base64 -d > ca.crt
kubectl -n mcp-tunnel get secret mcp-tunnel -o jsonpath='{.data.tls\.crt}' | base64 -d |
  openssl verify -no-CApath -no-CAstore -CAfile ca.crt &&
  kubectl -n mcp-tunnel rollout restart deployment/mcp-tunnel &&
  kubectl -n mcp-tunnel rollout status deployment/mcp-tunnel
```

Each `&&` lets the next command run only after success, so the rollout restart that serves the new certificate depends on verification. Without `OK`, revoke nothing. Substitute the install's own name if it isn't `mcp-tunnel`. Research preview tunnels require release 3.0.0 or later.